A paralegal opens the summary file for a new engagement and wonders what belongs at the very top. In Anthropic's claude-for-legal product-legal plugin, that file is `matter.md`, and the matter-workspace skill supplies its template:

```markdown
[WORK-PRODUCT HEADER — per plugin config ## Outputs — differs by role; see `## Who's using this` in the practice-level CLAUDE.md]

# Matter: [Client] — [short description]

**Slug:** [slug]
**Opened:** [YYYY-MM-DD]
**Status:** active
**Confidentiality:** [standard / heightened / clean-team]
```

The first line is a placeholder, because the work-product header follows the plugin config's `## Outputs` section and differs by role. The role information is under `## Who's using this` in the practice-level CLAUDE.md. The title pairs the client with a short description. Four fields follow: the slug (the matter's lowercase, hyphenated name), the opening date, a status that starts as active, and one of three confidentiality levels.